Two services at Omar's map-publishing company let Claude operate a desktop, and they were written months apart. Omar wants a single switch in his admin panel that turns magnified screen captures on or off for both, but the same line of code does not suit both services.

The reason is that Claude's beta Messages API places the zoom control differently in its two forms of computer use. The older service uses the single tool `computer_20251124`, where zoom is the top-level boolean `enable_zoom`. The other uses the computer toolset `computer_toolset_20260801`, where zoom is controlled through `configs.zoom.enabled`. With the switch off, the two JSON definitions are:

```json
{
  "type": "computer_20251124",
  "name": "computer",
  "display_width_px": 1600,
  "display_height_px": 900,
  "enable_zoom": false
}
```

```json
{
  "type": "computer_toolset_20260801",
  "configs": {"zoom": {"enabled": false}}
}
```

In the toolset, zoom is enabled by default, so turning it off takes the explicit override.